Seats on a Claude Enterprise plan with a finite pool of purchased seats are taken at invitation time: an invite consumes one while it is still `pending`. The Admin API's create-invite endpoint has no seat or tier parameter, and the seat comes automatically from the lowest tier with availability. Three events return it to the pool: the invite is withdrawn, the invite expires, or the member is removed later.